Ravi runs platform engineering at a furniture retailer that already manages its own encryption keys with its cloud provider. He wants the data stored for a new Anthropic Workspace encrypted with one of those keys.

The Anthropic Terraform provider does this through `external_key_id`, an optional String argument of the `anthropic_workspace` resource. It holds the ID of a customer-managed encryption key (CMEK) configuration. When it is set, data stored for the Workspace is encrypted with the referenced key.

Two things have to be in place first. CMEK must be enabled for Ravi's organization, since setting the field requires it. A key configuration must also exist, and these are created with the External Keys API. Ravi then sets `external_key_id` to that configuration's ID. He should check the ID before applying, because the field is write-once and an attached key cannot be detached or replaced.